YMCA South Australia built more than 20 custom skills for Claude as a way to capture institutional knowledge. The skills encode organizational knowledge, brand standards and operational procedures. According to the Claude case study, that knowledge is now documented, consistent and accessible rather than reliant on individual staff members. The skills provide continuity when someone goes on leave or moves roles.